**Keeping sandbox-loosening switches off for all developers**

To stop developers from turning on options that weaken Claude Code's Bash sandboxing through `~/.claude/settings.json` or `--settings`, an administrator writes an explicit `false` for each option in managed settings. Eight keys under `sandbox` are locked this way. Two sit in `network`: `allowAllUnixSockets` and `allowLocalBinding`. One sits in `filesystem`: `disabled`. The other five are directly under `sandbox`: `allowAppleEvents`, `allowNestedUserNamespaces`, `allowNewRepositories`, `enableWeakerNestedSandbox` and `enableWeakerNetworkIsolation`.

```json
{
  "sandbox": {
    "filesystem": { "disabled": false },
    "network": { "allowAllUnixSockets": false, "allowLocalBinding": false },
    "allowAppleEvents": false,
    "allowNestedUserNamespaces": false,
    "allowNewRepositories": false,
    "enableWeakerNestedSandbox": false,
    "enableWeakerNetworkIsolation": false
  }
}
```